**I'm writing our team's style guide for `ant` scripts. When should people use flags, standard input or file references?**

Let the shape of the data decide. The `ant` CLI for the Claude API offers three mechanisms for a request body:

- **Flags** fit scalar fields and short structured values, such as `--name "Researcher"` or `--model '{id: claude-opus-5-6}'`.
- **A stdin document**, written in JSON or YAML, fits nested or multiline bodies.
- **`@file` references** pull a file's contents into a string or binary field.

One command can combine all three, as this one for the beta agents resource does:

```bash
ant beta:agents create \
  --name "Researcher" --model '{id: claude-opus-5-6}' <<'YAML'
system: "@./prompts/researcher.txt"
YAML
```

Add a warning to the guide: a stdin document can name any readable file, so use only trusted ones.